Marta leads a small team that qualifies inbound leads for a payroll vendor. Her reps keep typing answers to the same product questions, and she is unsure what to set up first with Claude. John Albert, a business development rep at Anthropic, advises in his August 7, 2026 article on how his team uses Claude to build the knowledge base before the workflows. The knowledge base is a single external-facing document that collects the questions a team answers repeatedly, along with its best answers. On Albert's team, Claude reads that document before drafting any reply the reps send. He notes that nobody has to write it by hand. Marta can point Claude at her team's relevant product docs and team channels and have it build the first version.